Steering Claude inference to a chosen geography depends on three things: platform, API and model. Messages API requests can do it on the Claude API, Claude Platform on AWS and Claude Models on Google Cloud (Anthropic managed). Managed Agents can do it on the first two of those only. The model must also appear on that platform's list of select models, and the lists are not the same. The feature is called data residency, its inference control is `inference_geo`, and it is marked Available for each of these platform and API pairings.